**We'd like our shopping agent to remember customers between visits. Right now I'm keeping a markdown file per user. Where should this information really live?**

Anthropic's commerce agents guide (September 2, 2026) says long-term memory, the facts that should survive across sessions, belongs in your systems and not in the model. It is something your team builds, in three parts: storing facts, writing them and reading them. A flat markdown profile works while profiles are small and the agent is the only reader. Most production commerce agents outgrow it, the guide says, and the practical replacement is the database you already operate. A database stays queryable as the store grows, lets you build deterministic behavior on specific attributes, and joins to the user data you already have.